**Q: If my Claude Code plugin bundles a stdio MCP server, I assume Claude Code launches it and it stops when I quit. Have I got that right?**

Yes. A stdio Model Context Protocol (MCP) server runs locally as a child process. Claude Code spawns and manages that process and communicates with it via stdin/stdout, and the server terminates when Claude Code exits.

The mcp-integration skill in Anthropic's plugin-dev toolkit calls stdio the best type for local tools and custom servers. The use cases it lists are file system access, local database connections, custom MCP servers and NPM-packaged MCP servers.